A screenwriting tool shows Claude's draft scene on screen piece by piece as it arrives. Its developer worries about output that begins and then falls silent, and asks whether the C# app would hang forever.

It wouldn't with the defaults. In the Anthropic C# SDK, a stream that has started fails after 5 minutes with no data. That limit measures silence on the stream, and the `StreamIdleTimeout` option controls it. The option can be set on the client or inside `WithOptions` for one call. Assigning `Timeout.InfiniteTimeSpan` removes the limit entirely.

```csharp
using System;
using System.Threading;
using Anthropic;

AnthropicClient client = new() { StreamIdleTimeout = Timeout.InfiniteTimeSpan };

await foreach (var message in client.Messages.CreateStreaming(parameters))
{
    Console.WriteLine(message);
}
```

In this example, `parameters` is a `MessageCreateParams`. A writer's tool that should notice stalls would keep a finite limit instead.